# Code review: removing the override from a Claude Approvals policy

A repository uses the Claude Approvals starter policy "Let Claude approve when Code Review passes". Claude Approvals is the GitHub check that reports missing pull request approvals, and this is the repository's current policy file:

```yaml
# .claude/approvals.yml
version: 1
mode: observe
rules:
  - purpose: "A change takes two people. When Claude's review passes, one is enough and Claude approves."
    paths: ["**"]
    verdict: { claude: comments, seats: 2 }
    override:
      - { if: "claude/code_review = pass", verdict: { claude: approves, seats: 1 } }
  - purpose: "A change in a .claude folder takes two people."
    paths: ["**/.claude/**"]
    nested: inherit
    verdict: { claude: comments, seats: 2 }
```

**Proposed change:** delete the two `override` lines so that Claude never approves.

**Comment on what the lines do.** The first rule asks for two people. Its `override` drops that number to one and lets Claude approve whenever `claude/code_review` reads `pass`. The second rule separately holds changes under `.claude/` at two people.

**Comment on the side effect.** The override is the only place where this file names `claude/code_review`. That name should stay in a rule matching the files you want reviewed, so that automatic Code Reviews continue, both in observe mode and after the policy is enforced. Each starter policy includes it. To stop Claude from approving while keeping the reviews, replace the override with the line that the other starter policy, "Keep two people on each change", puts in its first rule:

```yaml
    advisory: [claude/code_review]
```

**Comment on cost.** The file as it stands can trigger a billed Code Review at every push. The `mode: observe` line does not make those runs free, since observe mode is billed. Where the Code Review settings ask for fewer reviews, this policy adds reviews on top of them.